Before a board meeting, a chief of staff types a one-line request for slides on her company's rivals. She has not said how long the deck should be or what shape it should take, and she expects research to begin at once.

Questions come first under the competitive-analysis skill in Anthropic's anthropics/financial-services repository. In Phase 1, the scoping phase, the skill tells Claude to use the `ask_user_question` tool before any research or slide-building and not to guess. The tool takes up to 4 questions, and the skill asks for the answers to be gathered in one round if possible. The reason is that the request is ambiguous: a 20-slide peer benchmarking deck and a 5-slide market map are both "competitive analysis", yet they take completely different shapes.